The Optibot Code Review plugin for Claude Code supports three review modes. In the first, it reviews local changes that have not yet been committed. In the second, it compares the working branch against a base branch, such as main. In the third, it analyzes a standalone diff or patch file. These modes differ in which body of changes Optibot is given to examine.